**Seeing context growth before turning on compaction**

To judge what context compaction (summarizing the conversation history to free up tokens) saves, a developer needs a run in which nothing is summarized. One such reference run has `claude-sonnet-4-6` act as a customer service agent and process 5 queued support tickets through the Anthropic Python SDK's beta tool runner, with no `compaction_control` argument passed. Classifications, knowledge base searches and drafted replies all pile up in the history. This is the baseline in "Automatic context compaction", the Claude Cookbook tutorial dated November 24, 2025, which covers SDK-based compaction and recommends server-side compaction for anyone using Opus 4.6.